A policy analyst named Devon has a routine for hard questions: ask one thing, read the answer, spot a gap, ask a follow-up, and repeat for an hour. His current question, why bus ridership recovered in some mid-sized cities and not others, has many angles, and he is tired of steering every step.

Research in Claude takes over that loop. With Research on, Claude works agentically, meaning that it chooses its own next steps. It runs multiple searches, each building on the earlier ones, and decides exactly what to look into next. It examines the question from different angles automatically and works through the open questions systematically.

Devon needs a paid plan (Pro, Max, Team or Enterprise) and web search turned on. In Claude on the web, Claude Desktop or Claude Mobile, he clicks the "+" button at the bottom left of the chat, selects "Research," and asks his question.